**Segment comparison in a Claude feedback analysis**

Segment comparison is a follow-up step after an initial user feedback analysis in the Claude app. Claude breaks the results down by meaningful groups of users and identifies which issues matter most to each one. It can, for example, show how the top three pain points differ between enterprise customers and SMB (small and midsize business) customers. The breakdown helps a team prioritize high-value users or unique needs.